No engineer is free this week at a florist-ordering assistant, so the founder, an Organization Admin, wants to hook up a garden-center chain's bucket without a script.

The Claude Console handles this for Enterprise Frontier Safeguards (EFS) on Claude Platform:

1. Open the Data retention page at https://platform.claude.com/data-controls/retention.
2. Select **Organization** at the top.
3. Under **Storage destinations**, follow **Connect storage**.
4. In the dialog box, select **Use this storage destination exclusively for one of your customers** and the chain's user profile.

Step 4 can't be postponed. The profile can't be added later, and without it other customers' data can end up in the chain's bucket. If the checkbox doesn't appear, the founder cancels and has the bucket registered with the Admin API. During the beta, a talk with the Anthropic account team comes before the attach.